**Planning for failures in a key-cleanup tool**

Amara is writing a cleanup utility for a game studio that permanently disables unused Claude API keys. Before shipping, she wants a list of the failures her code should recognize, so that the tool prints something more useful than "request failed."

The utility calls Revoke API Key, `POST /v1/organizations/api_keys/{api_key_id}/revoke`, which is a beta organization endpoint of the Claude API. It has two specific error codes, and both arrive with HTTP status 403:

- `api_key_requester_unconfirmed`
- `sandbox_egress_restricted`

Like any method, it can also return the Claude API's general HTTP errors, so Amara keeps a fallback branch for everything else. She gives each 403 code its own log message, read from `error.details.error_code` in the response body. For 5xx errors she resends the request, since the key might still work.